Mirela builds a storefront with Claude Code in VS Code. Halfway through renaming CSS classes, she is tired of approving each file change, and she has been wondering whether she must restart the conversation to loosen things up.

She doesn't need to. A permission mode sets which actions Claude can take without asking first, and the Claude Code VS Code extension lets her change it mid-session by clicking the mode indicator at the bottom of the prompt box. Its labels correspond to these config values:

| Label in the indicator | Mode |
| :- | :- |
| Manual | `default` |
| Accept edits | `acceptEdits` |
| Plan | `plan` |
| Auto | `auto` |
| Bypass permissions | `bypassPermissions` |

Mirela picks Accept edits, which allows file edits without a prompt. Auto is listed only when auto mode is available, and Bypass permissions is listed only after the **Allow dangerously skip permissions** toggle is turned on in the extension settings.